**Briefing: the DocuSeal plugin for Claude**

DocuSeal is a plugin listed in the Claude marketplace under the line "Sign, send & manage documents with DocuSeal". It deals with e-signatures, meaning signatures collected electronically. The marketplace page carries an "Add to Claude" link.

*What it does.* The listing names three jobs, and says that all of them are done through Claude. A user can create document templates, send those templates out for signing, and track the status of submissions, the listing's term for what has been sent to signers.

*Who it is for.* In the listing's own words, DocuSeal is "Built for teams that need fast, simple e-signatures without leaving their workflow." That sentence is the listing's description of the intended audience.

*What it provides.* The plugin comes with five tools, which are the named operations available once it is added:

- `search_templates`
- `create_template`
- `send_documents`
- `search_documents`
- `load_template`

Three of the five names refer to templates: `search_templates`, `create_template` and `load_template`. The other two, `send_documents` and `search_documents`, refer to documents. Going by the names, the template tools match the first of the three jobs, preparing something to be signed, while the document tools match the second and third, sending it out and following its status.